"Long results are shortened" is a rule of self-hosted Claude Managed Agents that separates what the server stores from what the model reads. After a tool on a Model Context Protocol (MCP) server returns a lengthy result, the server stores up to 8 MiB of it, yet the model might read only part. An accepted, stored result is therefore not a guarantee that the agent had all of the content in view.